While documenting his team's agent setup, a technical writer needs the exact name of every tool that a security plugin adds, because the internal guide has to spell each one correctly.

The plugin is GoPlus AgentGuard, an AI-agent security framework in the Claude plugin marketplace, and its listing names seven MCP tools:

```
skill_scanner_scan
registry_lookup
registry_attest
registry_revoke
registry_list
action_scanner_decide
action_scanner_simulate_web3
```

The names fall into three groups by prefix. One begins with `skill_scanner`, four begin with `registry`, and two begin with `action_scanner`. The listing describes the tools' jobs as scanning skills, looking up and managing a trust registry, evaluating runtime actions against policy, and simulating Web3 transactions. It gives the tool names without parameters, so his guide can record all seven names and those four jobs.